**Overdetermined evidence: the standard for exclusion**

"Overdetermined" is the standard of evidence for moving a Claude model tier out of a cost-search grid and into the above-grid extension, where it is treated as a quality probe. Failing the price projection is not sufficient. There must also be no measured or reported token-economy evidence that the tier closes the cost gap in this workload's regime. Smarter tiers spend fewer tokens per task, but the size of that saving depends on the regime and the model pair, and readings so far are single draws that indicate direction only.